A consultant wants a real model for the header of his first skill, a SKILL.md file of custom instructions for Claude. Anthropic's guide "How to create Skills" shows the docx skill as a real-world example, with three frontmatter fields, name, description and license:

```yaml
name: docx
description: "Comprehensive document creation, editing, and analysis with support for tracked changes, comments, formatting preservation, and text extraction. When Claude needs to work with professional documents (.docx files) for: (1) Creating new documents, (2) Modifying or editing content, (3) Working with tracked changes, (4) Adding comments, or any other document tasks"
license: Proprietary. LICENSE.txt has complete terms
```

The description first states capabilities, then lists the .docx situations that should trigger the skill. That wording matters because the guide says only the name and description influence triggering. He can borrow the pattern of capabilities followed by numbered triggers.